**Q: We're making a breaking change to our MCP extension. I assume we rename it with a `-v2` suffix?**

Usually you don't. In the Model Context Protocol, an extension identifier (the `{vendor-prefix}/{extension-name}` string) stays the same through breaking changes. An extension called `io.modelcontextprotocol/my-extension` keeps that name even after an incompatible update.

A fresh identifier like `io.modelcontextprotocol/my-extension-v2` is reserved for one situation: the old behavior and the new behavior must coexist under a single protocol revision. If that isn't your case, leave the identifier alone. An Experimental or Beta extension should signal the break by adding or incrementing a `revision` string in its settings object instead.